Inspection, diagnosis, and export each have named tools in one Claude marketplace plugin. Diagnosis uses `diagnose_workload`, and export uses `export_terraform`. Templates are covered by `browse_templates` and `get_installed_template`, and files by `get_app_files` and `get_repository_files`. The remaining inspection tools are `get_resource`, `get_pricing`, `get_image_build`, `get_command`, and `get_cpln_skill`. The plugin that lists these eleven tools is Control Plane.